To build the full URL of an Admin API sensitive action (a Claude Console organization request that can affect access, protections or data), append its short path to the organization prefix. Inviting someone, abbreviated `POST /invites`, becomes `POST https://api.anthropic.com/v1/organizations/invites`. The same prefix, `https://api.anthropic.com/v1/organizations`, applies to every request in the group except the one that sets data controls for one user profile:

```
POST /v1/user_profiles/{user_profile_id}/providers/google/data_controls
```